The `mode` field of a `sandbox.credentials.envVars` entry in Claude Code takes one of two values. With `"deny"`, Claude Code removes the variable from the environment that it starts sandboxed commands with. With `"mask"`, the variable stays present but holds a sentinel, a stand-in value generated per session. The sandbox proxy, which outbound sandbox traffic passes through, swaps the real value back in on outgoing requests. As a result, tools such as `gh` and `npm` keep authenticating under `"mask"`.